**Design note: moving research work from chat to handed-off workflows**

**Problem.** A scientist who uses Claude only in a chat directs every step. The time savings therefore stop whenever the scientist steps away. AI Fluency for Scientists, a beta course on Claude Academy, addresses this by teaching learners to work agentically, which means handing over a whole workflow and knowing whether the result can be trusted.

**Trust as a requirement.** Delegation and testing are taught together. One stated outcome of the course is the ability to hand off a whole workflow and test whether the result deserves trust. A concrete product of that training is a tested skill that performs part of the scientist's work the way the scientist would.

**Related abilities.** The course lists two more outcomes alongside delegation. Learners practice asking for answers they can check, with the code, assumptions and sources shown. They also learn to get help analyzing sensitive data without sharing the data itself.

**Components.** Over the course, a learner builds three pieces, and each one answers a different need:

| Need | What the learner builds |
|---|---|
| Stop explaining the research again | A workspace where Claude already knows it |
| Keep up with the literature | An agent that finds new papers in the field and reports every week |
| Judge a newly released model | A five-task benchmark that shows whether it is better at the learner's work |

The weekly agent comes out of "Learn to work agentically," the same part of the course that produces the tested skill.